**Q: We moved a folder holding twenty Claude artifacts. I expected twenty move events in the Compliance API feed but found one. Are events missing?**

Nothing is missing. `GET /v1/compliance/activities` records the move as `claude_artifact_folder_moved`, which covers a folder for artifacts being moved into, out of or between other folders. It applies whether the owner or someone else moved the folder, and whether or not a folder is shared. The artifacts and folders inside travel with it, but they are not recorded as moves of their own, so a script that tracks locations has to account for the contents itself.

Creating a folder is a separate type, `claude_artifact_folder_created`, recorded for a new folder placed inside another folder or in none.